The finance module of a theatre company's back-office app runs two agents in a relay: one that knows spreadsheets and one that knows how the company allocates production costs. The developer assumed that ready-made and home-written expertise could not be mixed.

A single agent in Claude Managed Agents (beta) can hold both. Its `skills` array accepts pre-built Anthropic skills and custom skills side by side, as in this Python call:

```python
client.beta.agents.create(
    name="Financial Analyst",
    model="claude-opus-5-6",
    system="You are a financial analysis agent.",
    skills=[
        {"type": "anthropic", "skill_id": "xlsx"},
        {"type": "custom", "skill_id": "skill_01AbCdEfGhIjKlMnOpQrStUv", "version": "latest"},
    ],
)
```

The first entry is Anthropic's Excel skill, named by its short name. The second is an uploaded skill, here the cost-allocation rules, named by the `skill_*` ID returned at its creation.